**Which values does `allowed_callers` accept, and which Claude tool definitions can take `input_examples`?**

In the Claude Messages API, custom tools, the bash tool and the code execution tool all accept an optional `allowed_callers` array. Four values are valid in it: `"direct"`, `"code_execution_20250825"`, `"code_execution_20260120"` and `"code_execution_20260521"`. The version `code_execution_20250522` exists as a code execution tool type but is not on that list. All three kinds of definition also take an optional `cache_control`. The `input_examples` field, an optional array of objects, is narrower: custom tools and the bash tool accept it, while the code execution tool definitions do not list it.

```json
{
  "type": "bash_20250124",
  "name": "bash",
  "allowed_callers": ["direct"]
}
```